Before relying on Claude to report where two consecutive prompts diverged, check your model ID and platform. The Haiku models covered are `claude-haiku-5-5` and `claude-haiku-4-5-20251001`. For Sonnet, they are `claude-sonnet-5-6`, `claude-sonnet-5-5`, `claude-sonnet-5` and `claude-sonnet-4-6`. Opus coverage includes `claude-opus-5-6`, `claude-opus-5-5`, `claude-opus-5`, `claude-opus-4-8`, `claude-opus-4-7`, `claude-opus-4-6` and `claude-opus-4-5-20251101`. Mythos contributes `claude-mythos-5-2`, `claude-mythos-5-1`, `claude-mythos-5` and `claude-mythos-preview`, and Fable adds `claude-fable-5-2`, `claude-fable-5-1` and `claude-fable-5`. The platforms are Claude Models on Google Cloud (Anthropic managed) and the Claude API, and on both the status of cache diagnostics is stable.